A developer tuning a support ticket triage tool sent one ticket at two neighboring settings, and the higher one came back having used fewer reasoning tokens. He is ready to ship based on that single result. The setting is effort, the Claude API control for how many tokens Claude spends on a response, and token use at a given level varies from run to run.

Anthropic's own test shows this overlap. Across three runs on Claude Opus 5.5, one run at `high` used less thinking than any run at `medium`: thinking tokens ranged over 19–116 at `high` and 77–97 at `medium`.

One request per level is too little evidence. He should send many real tickets at each effort level, record output and thinking tokens for every call, and compare the averages.